**Q: What was Zapier working on next with Claude and MCP?**

At the time of Anthropic's Claude Enterprise case study, Zapier was pursuing what the study calls its MCP platform strategy. MCP stands for Model Context Protocol, which Zapier uses to connect Claude to internal tools and data sources through MCP servers.

Three efforts were under way. Zapier was creating internal MCP servers that help Claude navigate its codebase. It was building team-specific tools for areas like developer experience and design. It was also exploring how Claude could power more sophisticated customer-facing agents through the Zapier platform, an effort described as exploration rather than as a finished product.